**My plugin's README tells people to add the marketplace and then install, because I thought that Claude Code always needs two commands. Is there a shortcut?**

The `--marketplace` option adds the marketplace (the catalog that lists your plugin) and installs the plugin in a single step, provided that the user's Claude Code is recent enough. Inside a session, on v2.1.275 or later:

```
/plugin install deploy-helper --marketplace your-org/your-marketplace
```

From the shell, on v2.1.292 or later:

```bash
claude plugin install deploy-helper --marketplace your-org/your-marketplace
```

The two forms have different minimum versions, so state both in the README. Users on older versions can use the two-step route: `claude plugin marketplace add your-org/your-marketplace`, followed by `claude plugin install deploy-helper@your-marketplace`.